Bash and code execution are two Anthropic-provided tools on the Claude API, and what separates them is who runs the code. The bash tool is client-side: Claude emits shell commands, and the developer's harness (the application code handling tool calls) executes them. The code execution tool is server-side: the code runs in a container that Anthropic hosts, and nothing is executed on the client.